Grouping Access Transparency events by individual employee is impossible, but grouping them by Anthropic team or by reason works. Each `anthropic_access` activity in the Compliance API Activity Feed names the team in `accessor_department` (`Safeguards`, for instance), the reason in `reason_code` (such as `safety_review`), and the time of access in `accessed_at`. The person stays anonymous because one field is fixed at `{ "type": "anthropic_actor", "email_address": null }`. That field is `actor`.